**Why can't Claude `git push` from my remote box?**

*When I ssh in from my terminal, `git push` works because my agent gets forwarded. In a Claude Desktop SSH session on the same machine, the push has no credential. Shouldn't Desktop forward my agent too?*

It doesn't. Claude Desktop connects with SSH agent forwarding turned off, and it doesn't copy Git credentials from your computer. The forwarded agent that your terminal relies on is therefore absent when Claude Code runs on the remote machine through Desktop.

Set up a Git credential on the remote machine itself for commands that need one, such as `git push`. Then start a new session in Claude Desktop.